Answers in a gardening advice app got noticeably longer after the move to Claude Opus 5, overflowing the small chat panel. The developer turned down the setting for how hard the model works, expecting shorter replies, but they still run long.

Two things explain this. Claude Opus 5's default user-facing responses run longer than those of prior Opus models. And the setting in question, the effort parameter, controls how much the model thinks rather than how much it says. Lowering effort can reduce thinking volume without reliably shortening the visible response. Response length on Claude Opus 5 has to be prompted for explicitly. A short instruction is effective, such as one beginning "Keep responses focused, brief, and concise," added to the app's prompt.